When Claude works in a Slack channel through Claude Tag, it can put its output on a web page at claude.ai and drop the link into the thread. Access follows the channel the page came from, so a page made in a public channel is open to the whole workspace. Releasing the sandbox that ran the session doesn't take the page down. A page published this way is called an artifact.